# Coding standard: handling conversation history on Claude models with preserved thinking

These rules apply to any service that sends multi-turn conversations to Claude Haiku 5.5, Claude Sonnet 5.5, Claude Opus 5.5 or Claude Fable 5.2 through the Claude API. All four have preserved thinking: if the application edits an earlier turn, the thinking blocks already sitting after that turn become invalid, and the request can come back with a 400 error.

**Rule 1. Do not rewrite past tool results.** A helper such as this Python function is banned when its output replaces a result that was already sent:

```python
def prune(result_text):
    if len(result_text) > 2000:
        return result_text.splitlines()[0]
    return result_text
```

It resembles the prune that Anthropic measured on an earlier model without preserved thinking, which swapped each search result of over 2,000 characters for a one-line extract at every task boundary. On the four models above, that swap counts as editing an earlier turn.

**Rule 2. Shrink history on the server.** Use server-side compaction, which replaces accumulated history with a summary. It is not treated as rewriting a tool result, and neither is server-side context editing, which clears stale tool results.

**Rule 3. Return assistant turns untouched.** Send each one back exactly as it arrived. Stripping its thinking blocks looks like a saving, but the request can fail or use more output tokens.

**Exception to Rule 3.** Turns retained after a compaction's summary have separate rules about when their thinking goes back and when it comes out. A request can still fail at that point, so check Anthropic's guidance on compaction and preserved thinking before writing the code that keeps those turns.